**Using Phished's ZIR app from inside Claude**

Someone who wants to work with Phished's ZIR app from within Claude can find a connector for that purpose in the Claude Marketplace on claude.com. The tagline on that Marketplace entry promises "Phished's entire ZIR app at your fingertips directly in Claude." The connector is called Phished, and the tagline is the listing's own description of it.